**Q: New to this. If I put `read:academy` on an Enterprise Admin API key, do I get anonymous counts or can I tell who's who?**

You can tell who is who. `read:academy` is the scope that lets an Enterprise Admin API key read Claude Academy enrollments through the Admin API, and members' email addresses are part of the data it can read. Anyone who holds the key therefore has access to those addresses along with the enrollments. Selecting the scope is up to the primary owner. It isn't a Compliance API scope, so an organization owner can't pick it and has to ask the primary owner.